A Slack channel that was set up in Claude Tag before Terraform managed it gets no protection from that history. If Terraform later removes the channel, its settings, sessions, memory and other Claude Tag data are deleted, and the action can't be reversed. In Anthropic's Terraform provider, the operation with this effect is destroying the channel's `anthropic_beta_claude_tag_slack_channel` resource, which deletion protection makes a two-apply procedure. This applies to Claude Enterprise organizations, the only ones with access to the beta Claude Tag API.